A finance lead might want both a monthly ceiling on one Claude Platform workspace and an email when spending hits a particular amount. The ceiling comes from choosing the workspace under **Workspace limits** at `platform.claude.com/spending/spend-limits` and clicking **Set limit** or **Adjust limit** beside **Monthly spend limit**. The alert depends on billing: if Anthropic bills the organization directly, clicking **Add notification** or **Edit** beside **Email notifications** sets it up. All of these controls are on the Claude Console's Spend limits page.